A prompt that asks Claude for a battlecard library (a set of sales reference cards, one per competitor) can spell out the research in three steps. First, it tells Claude to pull closed-lost deals from the CRM for a set period, such as the last 6 months, where named rivals appear in the competitor field. Second, it asks Claude to read the deal notes and report the patterns for each competitor. Third, it has Claude search the web for the competitors' websites, G2 reviews and recent positioning to find additional information.